Input requests from an MCP Task can't be met in Claude Managed Agents (beta). An MCP Task is a long-running MCP call in a session with async tools, and a session has no way to give it input. If the task asks for some, Anthropic's server closes the call with an error result and sends the MCP server a cancel request. A cancel request also goes out when Anthropic's server ends the script, such as at an interrupt. In both cases the work might still complete on the MCP server.